The Model Context Protocol (MCP) Security Interest Group was restructured as a routing group on 2026-08-26. In the same change, its biweekly office hours were replaced with a monthly agenda-driven call and a digest. The charter's changelog linked the change to a core maintainer meeting and to discussion #3316 in the modelcontextprotocol/modelcontextprotocol repository on GitHub.